Tool definitions persist across a Claude API message thread (beta), but MCP connection details do not. A server's URL and its authorization token are not stored by the API, so the client supplies them again on each turn that uses the server. Swapping in a new token between turns is allowed and needs no new thread. Everything else about the server list has to equal what the create request sent. The request field that carries these details is `mcp_servers`.